An old share can jump to the top of a member-owned plugin's share list. The Claude Enterprise Plugins API returns shares newest first, and when the plugin's owner changes a share in claude.ai, the share's timestamp moves to the moment of that change. A share that was never changed keeps the time at which it was given. The field behind both the ordering and the timestamp is `granted_at`.